A Kubernetes cluster is not a prerequisite for giving claude.ai members access to private Model Context Protocol (MCP) servers through a Claude Enterprise MCP tunnel. A team with a Linux host can run the tunnel stack, a few containers from Anthropic's published images, on that host with Docker Compose. Where the stack is going to run on Kubernetes instead, the deployment tool is Helm.